Bringing RingCentral communications into the AI tools that people use every day is the goal behind a beta plugin on the Claude marketplace, and its listing calls the beta an early step in that direction. Further improvement is promised there as feedback comes in. The beta in question is RingCentral Phone, the plugin for calls, SMS and voicemail in Claude.